Tomás works evening shifts as a paramedic and studies law by day. He skipped tomorrow's contracts reading and hopes an AI tool will hand him notes on the assigned case.

The `/case-brief` skill in the law-student plugin, from Anthropic's claude-for-legal repository, tells Claude not to brief a case the student hasn't read. The skill treats a brief as a memory aid that cannot substitute for reading.

Enforcement comes through the holding check in drill-me mode, the plugin's stricter questioning style. Before anything else, Claude is instructed to ask the student for the holding, which is the court's answer to the question it decided:

> "You've read this case. What's the holding? One sentence."

If Tomás can't state it, the skill has Claude send him back to read the case. Once he can, Claude asks him for the facts, issue, reasoning and rule in turn.